A founder who runs a twelve-person design studio has started closing his own books with an AI assistant's help. The drafts look tidy and the totals balance, so he wonders whether he can put them straight into the ledger and skip his outside bookkeeper this month.

The tool he uses, the journal-entry skill in Anthropic's finance plugin (repository anthropics/knowledge-work-plugins), answers this in its own opening notice: "This command assists with journal entry workflows but does not provide financial advice. All entries should be reviewed by qualified financial professionals before posting." The skill's job is preparation: debits, credits, supporting detail and review documentation. The warning covers all entries, whatever their type. The founder should therefore treat what Claude produces through the skill as a draft, hand it with its supporting calculations to a qualified financial professional, and post only after that review.